# NetSuite Records and Their Infor M3 Counterparts in Claude for Manufacturing

The skills in the Claude for Manufacturing plugin describe ERP (enterprise resource planning) data in Oracle NetSuite terms, since NetSuite was the first ERP the plugin supported. For a plant on Infor M3, the file `shared/erp-connectors.md` sets out the differences and is meant to be read ahead of every M3 pull. The comparison below covers its item, sales, purchasing and planning records.

| Data | NetSuite | Infor M3 |
|---|---|---|
| Part master | `item`, `assemblyitem` | `MMS200MI_SearchItem`, `MMS200MI_GetItmBasic` |
| Item at a warehouse | `item` by location | `MMS200MI_GetItmWhsBasic`, `MMS200MI_GetItmWhsBal` |
| On hand by location and lot | `inventorynumber`, `location` | `MMS060MI_List` |
| Sales orders | `salesorder` | `OIS100MI_SearchHead_LimitedOutput` |
| Shipped lines | `itemfulfillment` | `MWS411MI_LstDelLnByOrd`, `DRS100MI_LstShipment` |
| Purchase orders | `purchaseorder` | `PPS200MI_SearchHead`, `PPS200MI_LstLine` |
| Receipts | `itemreceipt` | `PPS200MI_LstReceiptsByPO` |
| Suppliers | `vendor` | `CRS620MI_SearchSupplier`, `PPS115MI_LstAltSupplier` |
| Usage and open demand | usage history | `MMS080MI_LstMtPlByItmWhs` |
| Server clock | account time zone | `ARS200MI_ServerTimeZone` |

Several rows pair one NetSuite record with two M3 calls. Shipped lines are an example: `MWS411MI_LstDelLnByOrd` lists delivery lines, and `DRS100MI_LstShipment` covers the shipment, for which the plugin uses `DepartureDate` and `HighestShipmentStatus`.

Two field names are worth remembering. In the output of `MMS060MI_List`, the lot is held in `BatchNumber`. For the server clock, the plugin reads the `UTCTime` field of `ARS200MI_ServerTimeZone`, where a NetSuite plant relies on the account's time zone.